Marta, a platform engineer, maintains a Rust tool that edits her organization's federation setup by building URLs and HTTP requests by hand, and she keeps mistyping paths. The Anthropic Rust SDK gives her typed methods for federation rules, reached through `client.organization().federation().rules()`. There are five:

- `create(RuleCreateParams)` sends `POST /v1/organizations/federation_rules`.
- `retrieve(RuleRetrieveParams)` sends `GET /v1/organizations/federation_rules/{federation_rule_id}`.
- `update(RuleUpdateParams)` sends `POST /v1/organizations/federation_rules/{federation_rule_id}`.
- `list(RuleListParams)` sends `GET /v1/organizations/federation_rules`.
- `archive(RuleArchiveParams)` sends `POST /v1/organizations/federation_rules/{federation_rule_id}/archive`.

Each method takes its own params type, and Marta awaits the call to get the result. Awaiting `list` gives her a `Page<FederationRule>`. Awaiting `create`, `retrieve`, `update` or `archive` gives her a single `FederationRule`.